**Q: The list of MCP security topics is long. Our server's tools return state handles, and a teammate is writing the client. Who should read what first?**

Split the Model Context Protocol (MCP) security topics by what each of you builds.

For your server, State Handle Hijacking is the one that matters most, because it applies when a server's tools return state handles.

For your teammate, three topics matter most to anyone building an MCP client: Mix-Up Attacks, OAuth Authorization URL Validation, and Server-Side Request Forgery.

MCP's Security Best Practices describe the attacks and how to prevent them, and the Security Considerations in the specification state the requirements.